**My first MCP pull request was merged. Can I become a Member now?**

*I heard one merged PR is all it takes to get into the org.*

A merged PR, or another accepted contribution, is just one item on the list. In the Model Context Protocol (MCP) project, a Member is an established contributor, and SEP-2148 (the Contributor Ladder, created 2026-01-15) also asks for multiple contributions across code, documentation and/or community work. Your engagement has to be ongoing, since one-off contributions don't meet the bar. You need two-factor authentication turned on for GitHub, and existing Members must raise no objections within 7 days. The minimum timeline is 2-3 months of active participation, which is a floor and doesn't guarantee advancement. Sponsorship is required as well.